**What top-level fields should I expect when a connector request lookup succeeds?**

The example 200 response for Get Connector Request, `GET /v1/organizations/connector_requests/{directory_connector_id}` in the beta Connectors API for Claude Enterprise, has ten top-level fields: `blocked`, `connector_id`, `created_at`, `directory_connector`, `latest_requested_at`, `resolution_id`, `resolved_at`, `resolved_by`, `status` and `type`.

In that example, `blocked` is a boolean (`true`), `status` is `"approved"`, and `type` is `"connector_request"`. The fields `created_at`, `latest_requested_at` and `resolved_at` hold timestamps such as `"2019-12-27T18:11:19.117Z"`, while `directory_connector` and `resolved_by` are nested objects. There is no top-level `id`, because a Connector Request is addressed by `directory_connector.id`.